**Q: We run the Claude Agent SDK for TypeScript on a third-party provider and never set `permissionMode`. A teammate says we get auto mode, but I'm seeing manual approvals. Who's right?**

It depends on your version. Release 0.3.286 left an omitted `permissionMode` to Claude Code, so a `defaultMode` in settings applied. On third-party providers or with telemetry off, the session started in auto mode like `claude -p`, and manual approvals required `permissionMode: 'default'`.

Release 0.3.302 changed that. An omitted `permissionMode` began starting in `default` mode on third-party providers, with telemetry off, or on a fresh install. Your teammate is describing 0.3.286, and you are likely on 0.3.302 or later. To keep auto mode there, pass it explicitly:

```ts
permissionMode: 'auto'
```